Hannah has built a prompt asking Claude to order the passages from her school district's policy search, and she has been picking the answer out of the reply with string splits. She wants a Python list of identifiers.

Her step is LLM-based re-ranking, in which Claude reorders search results and returns document IDs. The example Python `reranker_fn` in the Claude Academy course "Claude with Amazon Bedrock" ends like this:

````python
result = chat(messages, stop_sequences=["```"])
return json.loads(result["text"])["document_ids"]
````

Here `chat` is a helper function that gets Claude's response, and it is called with three backticks as the stop sequence. The reply text is in `result["text"]`. `json.loads` parses that text as JSON, and the `document_ids` key holds the reordered IDs. These lines come from a basic outline of the function, so Hannah still builds `messages` from her prompt.